At a small newsroom, the engineer who looks after a fact-checking agent gets a question from an editor: can the agent open links that turn up in its web searches, or in the pages it has already retrieved?

The engineer lists the newsroom's agents with the `anthropic_beta_agents` data source, part of the Anthropic Terraform provider, which is in public beta. The answer is in one read-only attribute:

```
items.tools.agent_toolset_20260401.configs.web_fetch.url_sources.server_tool_results
```

`server_tool_results` says which of two tools, `web_search` and `web_fetch`, have results that contribute URLs that may be fetched. When nobody has set it, the value is null, and null allows both tools' results. So if the engineer finds null there, the editor's answer is yes for search results and yes for fetched pages.